**University lecturer here. Which Claude Academy course should I take, and should I send my class to the same one?**

Use two different courses. Yours is "AI Fluency for educators", with 4 lessons and 1 quiz in 1.5 hours. It helps faculty, instructional designers and education leaders apply the 4D framework (Delegation, Description, Discernment and Diligence) to course design, learning materials and teaching practice. Point your class to "AI Fluency for students", which has 5 lessons and 1 quiz and takes 3 hours. That course applies the same 4D framework to student life and builds skills for learning, career planning and academic success through responsible AI collaboration.